# Worked example: taking a custom skill from laptop to claude.ai

Priya has written a custom skill, a folder named `my-skill` whose `SKILL.md` tells Claude how to format her weekly report. She works on macOS and uses Claude Code.

**Validation.** She wants her frontmatter checked against the Agent Skills specification, which is the job of the `skills-ref` reference tool. Because it isn't preinstalled, she clones `agentskills/agentskills` from GitHub and installs the tool into a Python virtual environment the way its README explains. With the environment active, `skills-ref` is on her `PATH`:

```bash
skills-ref validate ./my-skill
```

**Local trial.** No upload is needed to try the skill in Claude Code. Priya copies the folder into `~/.claude/skills/`, confirms that `~/.claude/skills/my-skill/SKILL.md` exists, and starts `claude` in a project. A project's `.claude/skills/` folder or a plugin would also have been loaded by Claude Code.

**Packaging.** From the folder that holds `my-skill`, she runs:

```bash
zip -r my-skill.zip my-skill/
```

This makes the directory the archive's top level. With a different ZIP tool she would compress the folder itself instead of its files.

**Upload.** She opens claude.ai/customize/skills/yours, selects **Add**, then **Upload skill**, drops in the ZIP, and selects **Upload** when the page shows that button. The skill now appears in her list. Had the menu lacked **Upload skill**, she would have chosen **Upload plugin**. In the desktop app the path starts at **Customize**, then **Skills**, or **Plugins** if the sidebar shows that instead, and on the **Plugins** page **Upload skill** begins uploading the moment a file is added. On Team and Enterprise plans, the organization's settings must also allow uploads.